**I'm new to MCP and learn best from examples. Is there a sample server showing tools that return arrays or plain numbers?**

There is. Three demo tools were added to the `everything` server to demonstrate SEP-2106, the Model Context Protocol (MCP) proposal created on 2026-01-06 that loosens tool schemas to better support JSON Schema 2020-12:

- `get-weather-forecast` returns a raw array of hourly forecasts.
- `find-by-id-or-name` accepts either `id` or `name` as input.
- `get-count` returns a raw number.

You can read them on the GitHub branch `olaservo/servers@sep-834-json-schema-2020-12`, and the npm package is `@olaservo/mcp-server-everything-sep834@1.1.0-sep834.1`. SEP-2106 has Final status and is preserved as a historical record of the accepted design, so confirm the requirements for your own server in the current MCP specification and its changelog.